An audience gathered in a room or connected online can respond during a presentation by joining on their own phones or laptops, answering questions, offering ideas and contributing as the session happens. Word clouds, Q&As, live quizzes and real-time polls are the ways of engaging them. This is how Mentimeter describes the presentations made with Menti, its plugin listed in the Claude marketplace.